**Q: I've negotiated agreements for years, and my usual worry is that changing one clause affects five others. My understanding is that Definely's Claude plugin can show how an edit spreads through a contract. Is that correct?**

Yes, that matches what Definely claims. Its Claude marketplace listing says its MCP (Model Context Protocol) server can "run structural diffs to see how edits propagate across an agreement." A structural diff compares versions in terms of the contract's structure. The listing names three other capabilities alongside it: resolving definitions, validating cross-references and mapping dependencies. All four are part of what Definely describes as live, deterministic access to contract structure for AI assistants.